# Troubleshooting the new version of Claude projects (public beta, Team and Enterprise)

**The organization can't get the new projects at all.**
Some organizations are excluded. The exclusions include organizations that use Claude through a third-party provider such as Amazon Bedrock, use customer-managed encryption keys (CMEK), use zero data retention (ZDR, which includes ZDR for Claude Code), have enabled HIPAA, or have some custom data retention settings.

**Projects works for colleagues but not for one Enterprise user.**
Look at the seat first. Enterprise supports Premium seats, Standard seats, and usage-based seats other than Lite. On a Team plan the seat isn't the cause, because every Team seat works.

Next, check whether the Enterprise user has a custom role. Such a role needs six capabilities: Projects (beta), Chat, Code execution and file creation, Chat and Cowork unified, Claude Code, and Claude Code cloud sessions.

**Threads won't run on a user's own computer.**
A thread is what Claude starts for each piece of work in a project. Running threads on the user's own computer requires Remote Control to be on in Organization settings > Claude Code. Team and Enterprise plans both have it off by default.

**A project on the new version is read-only, and its scheduled tasks have stopped.**
Check whether Projects is off for the organization. In that state, existing projects on the new version are read-only, apart from those of some early access users, and the scheduled tasks in those projects stop.